Two gaps account for most teams, in Anthropic's opinion: they are unsure when Claude Design is the tool to use, or they have not yet imported their design system, the one setup step that keeps decks, docs and graphics on brand. No figures accompany the claim, which says only "most teams". Anthropic states this view on the page for a session that addresses both points, the on-demand webinar "Getting Started with Claude Design".